Edit two sets of files but apply just one: that is the pattern for bypassing a transaction-mode PgBouncer before self-hosted Claude Managed Agents goes to 0.20.0. Both releases' files receive the database's own address, which keeps a later rollback on a direct connection, while only the currently running release has the change applied. The value to edit is the servers' connection string, named `database.url` on Kubernetes.